# Worked example: computing `ui.domain` for an MCP App in Claude

**Situation.** A developer has an MCP server at `https://example.com/mcp`. The server provides an MCP App, which is interactive UI rendered inside a Claude conversation and built with the MCP Apps SDK. The same code also runs in another host that supports MCP Apps. One codebase can serve both, but the `ui.domain` format is defined by each host, so the developer needs the value in Claude's format.

**The rule.** For Claude, take the SHA-256 of the server URL, write it in hex, keep the first 32 characters, and append `.claudemcpcontent.com`.

**The calculation.** This Node command performs those steps. For a different server, replace `https://example.com/mcp` with that server's URL.

```shell
node -e 'const yourServerUrl = "https://example.com/mcp"; console.log(require("crypto").createHash("sha256").update(yourServerUrl).digest("hex").slice(0,32) + ".claudemcpcontent.com")'
```

The output for this URL is:

```text
c3d80a4ed901ee05b21755a88273b4a4.claudemcpcontent.com
```

**Placing the result.** The full name of the field is `Resource._meta.ui.domain`, and it sets the sandbox origin that serves the app. It goes on the content item that the `resources/read` handler returns, together with whatever else the resource has under `_meta.ui`. The fragment below shows only that part of the content item:

```json
{
  "_meta": {
    "ui": {
      "domain": "c3d80a4ed901ee05b21755a88273b4a4.claudemcpcontent.com"
    }
  }
}
```

**Checking the work.** If Claude displays an error in place of the app once the value is set, the "Troubleshoot MCP Apps" guide is the next stop.